Six build jobs at a drone-mapping company each need their own machine identity, and two new hires need invitations. The platform engineer tries to script both tasks with the Console Admin API key that already handles the company's cost reports, and neither task goes through.

Both tasks call for the other admin credential of a Claude Console organization, a token with the `org:admin` scope. Only such a token manages service accounts and federation; a Console Admin API key can't. Inviting members counts as a sensitive action, and by default only a token can perform sensitive actions. The engineer holds the admin role, so he signs in with the `ant` CLI and the `org:admin` scope to get a short-lived token that acts as him. The key can stay in place for cost reports, and it remains the only one of the two credentials that reads the Compliance API's Activity Feed.